**The approaching-limit notification on paid Claude plans**

The approaching-limit notification warns Pro, Max, and Ultra subscribers before Claude moves them onto usage credits. It appears when you are nearing your session limit, which resets every five hours, or one of your weekly limits. Verified Ultra accounts don't have a five-hour limit, and Max and Ultra plans have a separate weekly limit for Fable. Usage credits are purchased funds that pay for Claude at standard API rates after an included limit is fully used.